Archiving logs, notifying your own systems that a session ended, or pushing uncommitted changes to a snapshot branch all fit the window between the Claude Code child's exit and the teardown of its workspace. In Claude Code self-hosted environments (public beta, Team and Enterprise plans), the runner executes a script of yours in that window if it finds one in the directory set by `--hooks-dir`. That executable is the `post-session` lifecycle hook.